**Q: I'm porting an agent from the TypeScript Agent SDK to Python. Can I assume all the same hook events are available?**

No. The TypeScript Agent SDK supports additional hook events beyond those in the Python Agent SDK (`claude-agent-sdk`). A hook event is a point in the run at which your callbacks are called, and Python's `HookEvent` type lists ten of them:

```python
HookEvent = Literal[
    "PreToolUse",
    "PostToolUse",
    "PostToolUseFailure",
    "UserPromptSubmit",
    "Stop",
    "SubagentStop",
    "PreCompact",
    "Notification",
    "SubagentStart",
    "PermissionRequest",
]
```

Compare each hook in your TypeScript code with this list while you port it. An event that is missing from the list isn't among those the Python SDK supports.